To choose between reconnecting QuickBooks and going ahead with a partial briefing, a business owner first has to see that the cash data is missing. For that reason, an empty QuickBooks response or an error is supposed to leave the Cash header in the briefing, marked "n/a — QuickBooks unavailable (sync error or auth required)". The appendix also gets a line such as "Sources unavailable: QuickBooks — returned empty response". This handling is what Claude is told to follow by the business-pulse skill in Anthropic's small-business plugin.